Customers of a bicycle parts store type all sorts of things into its support chat. Some ask where an order is, some want a receipt mailed, some need an invoice, and many just ask whether a chain fits an older frame. The developer wrote a keyword filter to decide which messages deserve a function call, and it keeps guessing wrong.

The Claude Messages API can leave that decision to the model. Define `get_order_info`, `send_email` and `create_invoice` in `tools`, and set the `tool_choice` parameter like this:

```json
{"type": "auto"}
```

Under `auto`, Claude has four possible moves: call any one of the three tools, or respond without calling a tool. The chain question can get a plain reply, while the order question can produce a `tool_use` block, the part of the response that carries a call. `auto` works on every Claude model and is already the default when tools are provided.